Editorial fixes are the exception to the amendment route for the Model Context Protocol (MCP) Governance Working Group charter. The term covers typos, broken links and rewordings that do not change meaning, and such fixes may land autonomously. Any other amendment needs Working Group consensus followed by Core Maintainer approval. The charter keeps the editorial category intentionally narrow.